**A mistyped environment ID**

Retrieving an environment with a typo in its ID asks Claude Managed Agents (beta) for something that doesn't exist. The response is HTTP 404, and its error type is `not_found_error`. Had the request been malformed or short of a required parameter, the answer would have been HTTP 400 with `invalid_request_error`. Had its body exceeded the maximum allowed size, the answer would have been HTTP 413 with `request_too_large`.